Two checks apply to each call Claude makes through one hosting plugin, according to its Claude marketplace listing: the access the user approved, and the role that user holds in their organization. Read-only tools carry a label saying so, and a tool that would change something asks before acting. These rules are stated for Nimbus Land, the app hosting plugin with servers in Canada.